This start-up failure, with exit code 2, appears when Node is handed anonymous or named pipes for the decider connection:

```
decider unavailable: write error: read ENOTCONN
```

It comes from `srt-proxy` in Anthropic's Sandbox Runtime (srt) when it uses the two-stream flags `--decider-in` and `--decider-out` to reach the decider, the process that allows or denies requests. Switching to the single descriptor `--decider-fd`, or passing a socket pair, avoids it. The limit is specific to Node, since pipes work in both forms under Bun and with the compiled binary.